**I read that schema complexity limits went up on Claude Opus 5.6. Does that mean any JSON Schema works with strict tools now?**

Not any schema. Two things changed for structured outputs and strict tool use. A Claude Opus 5.6 request can have 256 strict tools (tools marked `strict: true`), compared with 20 on Claude 5.5 and earlier models. The limits on optional parameters and union-type parameters also don't apply.

The other JSON Schema limitations remain. For example, every object in a strict tool's `input_schema` must set `additionalProperties: false`. In addition, most keywords that aren't part of JSON Schema return a 400 error on Claude Opus 5.6.